The Topic Brief template belongs to the `/brief` skill in Anthropic's legal plugin (anthropics/knowledge-work-plugins) and shapes the output of `/brief topic [query]`. Its seven headings are:

```
### Summary
### Background
### Current State
### Key Considerations
### Internal Precedent
### Gaps
### Recommended Next Steps
```

Summary is a 2-3 sentence executive summary of findings. Current State gives the organization's current position based on available documents, and Gaps records missing information or sources that were not available.